**Union types in Go tool use with the Claude Messages API**

Several fields in a Claude request or response can hold more than one kind of value. The Claude Go SDK (`github.com/anthropics/anthropic-sdk-go/v2`) models these fields as union types, and a hand-written tool loop meets three of them.

*Tools going out.* A custom tool is an `anthropic.ToolParam` with a name, a description and an input schema. The schema's properties are an ordinary Go map, so no struct tags are involved. The `Tools` slice of `anthropic.MessageNewParams` holds `ToolUnionParam` values, so each tool has to be wrapped through the `OfTool` field first:

```go
addTool := anthropic.ToolParam{
    Name:        "add",
    Description: anthropic.String("Add two integers"),
    InputSchema: anthropic.ToolInputSchemaParam{
        Properties: map[string]any{
            "a": map[string]any{"type": "integer"},
            "b": map[string]any{"type": "integer"},
        },
    },
}
tools := []anthropic.ToolUnionParam{{OfTool: &addTool}}
```

*Content coming back.* Every item in `resp.Content` is a `ContentBlockUnion`, which is a flattened struct. Calling `AsAny()` returns the actual variant, ready for a type assertion or a type switch:

```go
for _, block := range resp.Content {
    if text, ok := block.AsAny().(anthropic.TextBlock); ok {
        fmt.Println(text.Text)
    }
}
```

A tool call, in which the model asks the application to run a tool, appears as the variant `anthropic.ToolUseBlock`.

*Results going out.* The answer to a tool call is a `tool_result` block of type `ContentBlockParamUnion`. The helper `anthropic.NewToolResultBlock(toolUseID, content, isError)` fills in that union. Its first argument is the `tool_use_id`, taken from the `ID` of the block that made the call: `anthropic.NewToolResultBlock(block.ID, result, false)`.

| Union | Direction | How code handles it |
|---|---|---|
| `ToolUnionParam` | request | wrap with `OfTool` |
| `ContentBlockUnion` | response | unwrap with `AsAny()` |
| `ContentBlockParamUnion` | request | build a result with `NewToolResultBlock` |